A consultant named Ingrid runs the same Go admin tool for several clients who use the Claude API. She wants the tool to fetch details about the organization at startup, before it does any other work. She has been searching her config files for an organization ID to pass in and can't find one.

No ID argument is needed. In the Anthropic Go SDK (anthropic-sdk-go), `client.Organization.Get` accepts a single argument, the context. It has no ID string and no params struct, and the path that it calls is fixed: GET /v1/organizations/me.

```go
// client is the SDK client and ctx is a context.Context.
org, err := client.Organization.Get(ctx)
if err != nil {
	return err
}
```

The method returns `(*anthropic.OrganizationInfo, error)`, so after the error check Ingrid's tool holds a pointer to an `anthropic.OrganizationInfo` in `org`.